`take_finished(seconds)` is the helper that collects completed background calls in Anthropic's Python async tool loop example for the Claude Messages API. It waits on the futures in `running`, a dict keyed by `tool_use_id`, then removes each done future from the dict:

```python
futures.wait(running.values(), timeout=seconds, return_when=futures.FIRST_COMPLETED)
for tool_use_id, future in list(running.items()):
    if not future.done():
        continue
    del running[tool_use_id]
    error = future.exception()
```

When `error` is `None`, the `tool_result` is built from `future.result()`. Otherwise it is built from the exception.